**Questions and answers: converting Claude's pixel coordinates after server-side resizing**

*My upload is bigger than the model's resolution limits. Will the Claude API refuse it?*
By default it won't. Claude downsizes the image and returns coordinates in the downsized version. Rejection happens when the image block sets `"transformations": {"oversized_image": "error"}`, or when the request goes beyond the API's request limits, which produces a validation error. Screenshots and zoom images returned in a `tool_result` to the computer use or browser use toolsets are also rejected when too large.

*What do I need in order to convert the coordinates back?*
You need the width and height in pixels of the file you uploaded, plus the limits of the model's resolution tier. From these you derive the resized dimensions and divide each coordinate by them, giving relative coordinates from 0 to 1.

*Does that work for a PDF?*
No. PDF pages are rasterized on the server at dimensions you don't control, so the required pixel size is unknown to you. Rasterize the pages yourself and resize them before uploading.

*Should I subtract anything for padding?*
Nothing needs subtracting. The padding Claude adds goes on the right and bottom edges alone, so (0, 0) remains the top-left pixel. Scaling x by one factor and y by another is enough.

*Can I apply the result to a sharper copy of the same picture?*
Yes. Multiply the relative values by the size of whichever surface you act on, whether the uploaded image, a full-resolution scan or a screen. On a HiDPI display, where screenshot pixels differ from logical coordinates, divide by the display scale factor as well.